To move off Zoom Phone's legacy call log endpoints, an integration switches to the call history endpoints. The partner-built Zoom plugin for Claude records the pairs in the API migration map of its phone skill. There, `GET /phone/call_history` is the replacement for the legacy `GET /phone/call_logs`, and `GET /phone/call_history/{call_history_uuid}` is the replacement for `GET /phone/call_logs/{callLogId}`.